An engineering manager approving a language port asks a simple question: who chose which model each agent runs on? Nobody on the team remembers deciding.

The test runs of Anthropic's Claude Code Migration Kit had the same gap. According to the kit's run notes, in Run 2 (C → Rust, 2026-06-11) model selection silently defaulted for every agent. The fix was to make the choice visible: the kit's feasibility step now produces a Model plan, which a human must decide on explicitly at a gate, one of the checkpoints in the process.

The notes report that it happened again. In Run 3, also on 2026-06-11, all subagents ran on the mid-tier model, once more as an untriggered default and for the second consecutive run. The notes call this exactly why the Model plan gate now exists.